**Q: I assumed the termination-review skill in Anthropic's employment-legal plugin ships with a built-in database of each state's termination rules. Is that right?**

No. The skill, found in the anthropics/claude-for-legal repository, says that it does not state the law. Jurisdiction-specific rules and release consideration periods are researched and cited at the time of each review, and they are not stored.

What the skill supplies is a checklist. Its purpose statement reads: "Most terminations are fine. A few are lawsuits waiting to happen." The checklist exists to catch that second kind before the decision is final, while the legal requirements for the employee's jurisdiction are looked up fresh for that review.